A developer choosing how many tokens Claude Opus 4.7 should spend can match the job to a level. Short, tightly scoped requests run efficiently at `low` effort; if such a task has several sections, add explicit checklists to the prompt. An ordinary workflow that needs solid output for less money fits `medium`. Advanced work that must weigh intelligence against token consumption fits `high`, frequently the best trade between quality and efficiency. In the Messages API, the chosen level goes in `output_config.effort`.